A bookshop chain gives Hana two weeks to show whether assistants help customers and staff. She cannot connect every system in that time, and she wants no risk of edits to listings.

The README of Anthropic's commerce-agents repository advises starting small and describes a pilot for each agent. A shopping pilot implements search and product details and stubs the rest. A stubbed method returns an unavailable result and changes no prompt bytes.

A merchant pilot implements the eight read methods and has the writes refuse. Digests and metrics then run with no write path, so the chain's staff get performance information while the merchant agent has no way to change anything. Hana implements these parts of `StorefrontBackend` and `MerchantBackend` first and leaves the others for later.